The Claude Partner Network reseller program offers partners certification and structured support. A partner's employees can build expertise with Claude and earn certification through Anthropic Partner Academy; Anthropic says this certification gives customers confidence in a partner's ability to make Claude work for them. Under structured support, partners provide technical support to their customers, backed by Anthropic.